# Decision guide: how to distribute what you built for Claude

Anthropic's directory, the catalog people browse inside Claude, accepts two submission types. A **plugin bundle** is a plugin folder listed with all of its components, and an **MCP connector** is one remote MCP server. The right route depends on what you have and on whether you want a public listing.

| What you have | Route |
| :- | :- |
| One or more skills | Put them in a plugin bundle |
| A remote MCP server | Submit it as an MCP connector |
| A remote MCP server and a plugin that references it | Submit both the connector and the bundle |
| A local MCP server | Include it in a plugin bundle |
| A plugin that needs no public listing | Use your own marketplace for Claude Code, or roll it out to your whole organization |

**Skills alone.** The directory has no submission type for skills. They reach it only inside a bundle.

**A remote server.** Always give it a connector submission of its own. A reference to the server inside a plugin you are submitting does not replace that step.

**A local server.** Packaging it as a desktop extension (MCPB) is no longer a way in. Desktop extension listings in the directory are deprecated, and the directory has stopped accepting local MCP servers in that format. The plugin bundle is the route for distributing one through the directory.

**No public listing.** A plugin can be shared without entering the directory at all. Your own marketplace serves Claude Code, and an organization rollout delivers the plugin to your whole organization.